**Telling two prefill 400 errors apart**

Status code 400 alone doesn't reveal why the Claude API refused a Messages API request that ends with a prefilled `assistant` message. For Claude 4.5 and earlier models, the reason could be trailing whitespace in the prefilled text, or it could be that structured outputs were requested through `output_config.format` in the same call. Both return the same status. To learn which limit the request hit, read the error's `message`, which says what caused it.